Kenji is a data scientist making his first request that offers Claude a function. He has a tool definition called `web_search_tool` and wants one complete call in which Claude chooses whether to use it.

The Claude Cookbook "Tool choice" notebook, published May 15, 2024, makes this request with the Anthropic Python SDK and Claude Haiku 5.5. The `tool_choice` parameter controls how Claude calls tools, and `auto` leaves the decision to the model:

```python
from anthropic import Anthropic

client = Anthropic()
messages = [{"role": "user", "content": user_query}]

response = client.messages.create(
    system=system_prompt,
    model="claude-haiku-5-5",
    messages=messages,
    max_tokens=2048,
    tool_choice={"type": "auto"},
    tools=[web_search_tool],
)
```

`user_query` is the question, and `system_prompt` holds instructions on when searching is appropriate. The `tools` argument is a list even with a single tool in it.